**What actually goes wrong if a Google data setting is left on under EFS?**

Requests can be kept somewhere other than your bucket. For Enterprise Frontier Safeguards (EFS, beta) on Claude models on Google Cloud, retained prompts and responses are meant to be stored in a Cloud Storage bucket in your own project. If Google's data retention setting or data sharing setting is on for Claude models in a project you linked, Anthropic can retain that project's requests outside the bucket. Either setting is enough to cause this, so both must be off in every linked project before you enroll.

New projects need no action, since both settings start off. If you use the Cyber Verification Program, ask your Anthropic account team before you change either one.